A legal technology trainer is writing a handout on checking contract drafts in Claude and wants the exact tool names that lawyers may come across. The Litera connector for Claude lists one upload tool and two comparison tools:

```
litera__upload_document
compare__compare_documents
compare__perform_redline_summarization
```

Both comparison tools carry the `compare__` prefix, and the upload tool carries `litera__`. In the handout she can describe the workflow the way Litera does: upload two or more document versions, ask Claude to compare them, and get a redline with a link to review it in the Litera viewer. She should also note that comparisons require a Practice of Law Pro or Advanced license.